**What does a sample request body for Claude's Create a Message call look like?**

The beta Claude API reference example for `POST /v1/messages` starts from these four fields:

```json
{
  "max_tokens": 1024,
  "messages": [{"content": "Hello, world", "role": "user"}],
  "model": "claude-opus-5-5",
  "stream": false
}
```

`max_tokens` caps the tokens generated on each call to the model, and models may stop before reaching it. `messages` holds the conversation so far, which here is one `user` turn. `model` names `claude-opus-5-5`, and `stream` is set to `false`.

Three more top-level fields complete the example: `system` (an array with one text block giving a date), `thinking` (set to `{"type": "adaptive"}`) and `tools` (one tool definition with a `name` and an `input_schema`).